About an hour of warning before a filament break came from equipment that was already owned. Claude found that an existing pump could work as a real-time gauge of polyester viscosity, according to CEO David Humphreys in an Anthropic customer story. The discovery followed an earlier AI finding on the same line: the extrusion pressure the team had been monitoring turned out to stand in for polyester characteristics and other key factors. Both findings concern the polyester mat line that TAMKO Building Products runs in Columbus, Kansas.